The Payhawk plugin for Claude, which brings spend management into Claude, gives employees a conversational way to handle their own company spending. They can submit expenses and reimbursements, snap in receipts and let them auto-match, and log mileage. Employees can also check card balances and limits, request new cards, and track where a payment or an approval stands.